For building an AI assistant in Zoom Team Chat, the partner-built Zoom plugin's `samples.md` reference recommends an official Zoom sample whose natural language replies come from Anthropic's Claude. That chatbot integrates the Claude API, tracks conversation history, manages context and can optionally stream its responses. It is written in Node.js and published at github.com/zoom/zoom-chatbot-claude-sample under the name zoom-chatbot-claude-sample.